**Five mistaken beliefs about updating the Anthropic C# SDK**

The Anthropic C# SDK is the `Anthropic` package that .NET applications use to call the Claude API. Its release numbers have the form major.minor.patch. The beliefs below are all wrong.

**"My code never mentions an API version, so it doesn't use one."** An API version, an identifier such as `2026-10-21`, applies to every request that the Claude API receives. Requests that go through the C# SDK have one even when application code says nothing about it.

**"Taking the latest patch gets me the latest API version."** Patch and minor releases leave the API version where it was. The SDK uses the API version that was current when its major version came out, so every release inside that major line stays on it.

**"A new API version reaches my application without any action from me."** The move happens when the project upgrades the SDK to a new major version. For `2026-10-21`, that upgrade is to 13.0.0, the first version that uses it.

**"Whatever I can call from my code is safe to build on."** Accessibility and stability are different properties. Library internals that happen to be public, but are neither intended nor documented for external use, may change in a backward-incompatible way in a minor release.

**"If I avoid internals, a minor release can't break me."** A second allowance exists. A breaking change may ship in a minor version when it isn't expected to affect the vast majority of users in practice. That wording still leaves a small group who can be affected, and any given application might belong to it.